**`--name` and `-n` in Claude Code**

The `--name` flag, shortened to `-n`, gives a Claude Code session a display name. That name appears in `/resume` and in the terminal title, and it can later be used to resume the session:

```bash
claude -n "my-feature-work"
claude --resume my-feature-work
```

A name set at launch isn't permanent. The `/rename` command changes it in the middle of the session, and `/rename` also shows the name on the prompt bar.